**Two metadata documents behind default MCP sign-in**

The authorization server's metadata and the MCP server's `/.well-known/oauth-protected-resource` document are where Claude reads OAuth URLs by default when a Claude Enterprise member signs in to a tunneled MCP server. This default breaks in two cases. A private authorization server usually lists internal hostnames, and sign-in fails when it does. A public authorization server causes the same failure when its source-IP allowlist blocks Anthropic's outbound IP addresses.